A developer at a wedding-planning marketplace wrote a small script that probes forbidden addresses from inside an agent pod. It marks every failure as "blocked," and today all rows came back green, even though the pod name had a typo.

The script wraps the manual startup-check test for self-hosted Claude Managed Agents sandboxes, used before upgrading in `closed` or `gateway` egress mode:

```bash
kubectl -n cma exec <pod-name> -c worker -- nc -z -w 3 <address> <port> && echo reachable
```

Three outcomes need separate handling. The word `reachable` means the sandbox's startup check would fail. When the address is truly blocked, `kubectl` reports the exit code and nothing more. An error message about the pod, or about `nc` itself, shows that the test never ran, so it says nothing about blocking. The typo produced that third case. Correct the pod name, use a running pod, and test again.